**Could polling Security posture wipe out our attestations?**

*A colleague warned me that since the Compliance API re-evaluates controls on every call, a scheduled job might invalidate what our admins attested. I'd hate to undo their work. Is that a real risk?*

Your colleague is mistaken on this point. A call to `GET /v1/compliance/organizations/{organization_id}/security_posture` ends no attestation. The endpoint evaluates each security control and reports that control's Security posture attestation, or `null`, in the entry's `attestation` field.

You may still see results differ between calls, for example because an end date came or Anthropic changed a recommended value, but your request didn't end anything. A `null` in `attestation` also doesn't prove that nobody attested the control.